**`updated_at` in an Academy Enrollment**

`updated_at` on an Academy Enrollment is the RFC 3339 timestamp of whichever event came latest: Claude Academy recording the enrollment, the last change to `status` or `badge_issued_at`, or the member moving the enrollment to this organization. The field is returned by the Claude API's List Academy Enrollments endpoint, `GET /v1/organizations/academy/enrollments`, which accepts an Admin API key with `read:academy` and is limited to Claude Enterprise organizations without HIPAA readiness enabled.

```json
"updated_at": "2026-12-08T18:04:10Z"
```